A renewals specialist knows his schedule is not quite accurate. One call was arranged by phone and never reached his calendar, and another entry is a vendor pitch he does not need notes for. He wants a chance to fix the list before any work is done on it.

The Common Room plugin's weekly-prep-brief skill builds in that chance as its second step. Before researching anything, Claude is told to show the meetings it found, giving the company, day, time and attendees for each, and to ask whether anything is missing or should be excluded.

At that point he can add the call arranged by phone and remove the vendor pitch. The research step that follows runs on the confirmed meetings, so his corrections decide which accounts and attendees appear in the brief.